Players of an interactive fiction engine can choose which Claude model narrates, and the engine trims story history using one guessed size for all of them. It throws away too much on some models and asks for overly long replies on others. The Claude Models API replaces the guess by letting a developer query token limits and capabilities programmatically.

The engine calls the List Models endpoint (the `models/list` method in the API reference). For every available model, the response includes `max_input_tokens`, `max_tokens` and a `capabilities` object. The developer can size the history against `max_input_tokens`, keep reply length within `max_tokens`, and check `capabilities` before enabling a feature. Limits really do vary: Claude Opus 4.5 has a 200K-token context window and 64K max output, while Claude Opus 5.6 has 1M and 128K.